Order matters when a connect token has leaked from a Claude Enterprise MCP tunnel and the Owner's check also finds the organization's own certificate authority (CA) revoked. Provided nothing unknown appeared among the certificates and tokens, fresh connect tokens are deployed first, even though calls stay broken until a replacement CA is in place. Only afterward does the Owner have the engineer carry out the steps titled "If the CA was revoked".